`subscribeToVideo` is the function that the HD video resolution guide in the Zoom plugin for Claude uses to limit concurrent HD streams in the Zoom Video SDK. It counts 720p subscriptions against `MAX_720P_STREAMS = 2`. Once two are in use, a further 720p request is downgraded to 360p before the video is attached.

```javascript
const MAX_720P_STREAMS = 2;
let current720pCount = 0;

async function subscribeToVideo(userId, preferredQuality) {
  let quality = preferredQuality;
  
  if (quality === VideoQuality.Video_720P) {
    if (current720pCount >= MAX_720P_STREAMS) {
      console.warn('Max 720p streams reached, using 360p');
      quality = VideoQuality.Video_360P;
    } else {
      current720pCount++;
    }
  }
  
  await stream.attachVideo(userId, quality);
}
```